Late on a Sunday, a hobbyist astronomer has a Rust script that uploads an observing report and pairs it with a question. What remains is sending it off and seeing Claude's reply in the terminal.

After a Files API upload, the Anthropic Rust SDK finishes the job with an ordinary message request. The user message, holding the document reference and the question, goes into `MessageCreateParams::new`, which here receives the model `"claude-opus-5-6"`, an array containing the message, and `16000`. `client.messages().create(params)` sends the request, and `.text()` gives the answer to print:

```rust
let question = MessageParam::user([
    DocumentBlockParam::from_file_id(&file.id).into(),
    ContentBlockParam::text("Summarize this report."),
]);
let params = MessageCreateParams::new("claude-opus-5-6", [question], 16000);
println!("{}", client.messages().create(params).await?.text());
```

The brackets around `question` stay even though the script sends only one message.